**Scorecard: is this eval slice worth your tokens?**

Given a choice of evals, or of slices within one eval, a hill-climb on a Claude-powered app should run on the candidate with the most signal per token. A hill-climb edits the app repeatedly and re-scores it, and the "mechanism" below is the thing being tuned, such as a memory store the agent writes to. Fill in three lines for each candidate.

**Line 1: Does the mechanism drive the score?**
Test: switch the mechanism off and run the eval again.
Pass: the score falls clearly.
Fail: the score barely drops. The eval is then measuring something other than what you tune, and no quantity of tuning will appear in its results.

**Line 2: Is it steady at a small number of reps?**
Test: look at the baseline's score for each rep (each repeated run).
Pass: the values sit close together.
Fail: they swing widely, which makes any "win" indistinguishable from variance. Either raise the rep count or pick a calmer slice.

**Line 3: Can you see why a variant won?**
Test: ask what evidence a winning round would leave behind.
Pass: something inspectable exists, for example a trace of tool calls, or an artifact that the variant wrote and later reused.
Fail: only a score difference comes out. Such a black-box delta cannot be attributed to a cause, and it may not generalize.

A fail on line 2 can be repaired with reps. A fail on line 1 cannot be repaired by tuning, so that candidate does not suit this mechanism.